**Where do I cap how much Claude can spend in our Slack channels? I've been through the Claude Tag admin settings twice and can't find it.**

It isn't in the admin settings. Claude Tag keeps spend limits on a separate usage page at `claude.ai/admin-settings/usage/claude-tag`, which an admin manages. Four things live there: the spend limit for the whole organization, the default limit that applies to channels, limits for individual channels, and a view of how much each channel has spent against its limit.

One exception may explain why you can't reach it. Organizations that are billed through a reseller don't get the usage page at all.